Claude for Nonprofits gives admins two controls, according to Anthropic: they manage who has access, and they manage which connectors their organization can use. Anthropic also says that it doesn't train its models on the organization's data by default. IT teams looking for Anthropic's security and compliance documentation can find it in the Anthropic Trust Center.